# Worked example: a refactor in Claude Code, from edits to hand-off

Priya is renaming a payment helper across a dozen files. After approving the first few diffs she trusts the direction, so she presses Shift+Tab until she reaches Accept Edits mode. File edits are now auto-approved for the rest of the session. When Claude wants to run the test suite, she still gets a prompt, because that mode leaves other actions such as shell commands subject to approval.

Midway through, she wonders about a naming convention. The question has no bearing on the refactor, so she uses `/btw`:

```
/btw is camelCase or snake_case more common for JSON keys?
```

A `/btw` question is a quick aside that is not added to the main conversation and does not consume context.

With the edits finished, she runs `/diff`, an interactive viewer of uncommitted changes and per-turn diffs. The viewer shows that the last turn renamed a function she meant to keep. She runs `/rewind`, which can roll the conversation, the code or both back to an earlier checkpoint, and then restates that step more precisely.

Next she runs `/simplify`, a skill (a packaged workflow) bundled with every Claude Code install. It reviews her recently changed files for reuse, quality and efficiency issues and then applies fixes. Since it changes code as well as reviewing it, she opens `/diff` again to read the result.

For the hand-off, she asks Claude for a summary and uses `/copy`, which puts the last response or a selected code block on the clipboard. Her teammate wants the whole discussion, so she also runs `/export`, which saves the current conversation to a file or the clipboard.